The Introhive MCP Server is powered by three kinds of data, according to Introhive's listing in the Claude marketplace: live relationship scores, engagement trends and network paths. Introhive claims that on this basis a firm's agents "move from answering questions to responding like they've been at your firm for years." The server is built for professional services firms and gives Claude access to their collective relationship network.